**Does data location have anything to do with Claude Tag network rules? I figured domain entries work the same for all customers.**

It does matter. The Claude Tag API, a beta for Claude Enterprise organizations only, treats some organizations as having restricted changes, and those organizations can't add or update domain entries. A domain entry is the rule in a Bundle that allows or blocks Claude's requests to the hosts it names. Organizations that store data outside the US are in the restricted group. They're one member of the group rather than its full definition, so storing data in the US doesn't by itself rule the restriction out. Confirm your organization's status before building automation that creates or edits entries.